**Overwriting an organization's allowed IP ranges in one step**

An administrator of a Claude Enterprise or Claude Console organization who wants to set the whole IP allowlist at once sends every range the list should hold in a single request. The write is atomic, and any existing range left out of that request disappears from the list. Whether the list is enforced does not change as a result. The Claude API method that does this is Replace IP Allowlist, part of the beta IP Allowlist API, called with `POST /v1/organizations/ip_allowlist`.